**I'm drawing the state diagram for our integration. What are all the transitions that end a customer's connection?**

Linked billing on Claude Platform (beta) has seven:

1. The customer unlinks your app.
2. Your back end ends the connection through the API.
3. An Admin of your organization unlinks the customer in the Console.
4. Your back end reuses a refresh token more than 30 seconds after its first use.
5. You remove the approving test user from the app's **Test users** list.
6. The customer approves again with other scopes.
7. You delete the app, ending every connection at once.

Number 6 loops back to linked, because a new connection replaces the old one. Only 1 and 2 send an email to the customer's Admin and Billing members; the other five send none.